When a page hangs on a loading indicator, a request's status can explain the cause where repeated screenshots show only the spinner. The browser use tool (`browser_toolset_20260801`) on the Claude API can hand Claude one text line per request, listing method, URL, status, MIME type, and timing. Your executor should clean these lines first, because the page controls them and request URLs often carry tokens or other secrets. Remove credential-like values that Claude shouldn't see and shorten very long entries. The member that does this is `read_network`, which is optional and off until enabled in `configs`.